**Am I right that Claude for Teachers can work from my state's academic standards, and in finer detail than just the top-level standard?**

Yes on both counts. Claude for Teachers has the Learning Commons connector, which lets Claude draw on academic standards in all 50 US states. According to Anthropic, the coverage goes below the standards themselves, down to the smaller learning competencies under each one. Whichever state you teach in, Claude can draw on a standard as a whole and on the narrower competencies beneath it. Claude for Teachers is free for verified K-12 educators in the US.